Mechanics at a bicycle shop tap a tablet to ask Claude for repair steps, then stare at a blank screen until the whole answer lands. They would rather start on step one while the rest is still being written.

Streaming solves this. In the Anthropic Rust SDK (beta), `client.messages().create_stream(params)` returns events as they arrive, instead of one finished message. Each call to `stream.try_next().await?` reads the next event. `event.text_delta()` returns an `Option`, so `if let Some(text)` prints the events that hold text and skips the others:

```rust
let mut stream = client.messages().create_stream(params).accumulate().await?;
while let Some(event) = stream.try_next().await? {
    if let Some(text) = event.text_delta() {
        print!("{text}");
    }
}
```

The `accumulate()` call in the first line also builds the full message, which `stream.final_message().await?` returns after the loop.